**Reading results from the Claude API code execution tool**

The code execution tool gives Claude two sub-tools inside a sandboxed container: `bash_code_execution` for shell commands and `text_editor_code_execution` for viewing, creating and editing files. Each reports back in its own shape, so a parser should branch on the `type` of the result.

A shell command produces a `bash_code_execution_result` with four fields. `stdout` holds what a successful run printed, and `stderr` holds error messages when execution fails. `return_code` is 0 on success and non-zero on failure. The fourth field, `content`, is a list with one entry for every file the command left in `$OUTPUT_DIR`, the per-call output directory. Each entry has a `file_id` that you use to fetch the file through the Files API.

File operations return one of three types:

| Operation | Result type | Fields |
| --- | --- | --- |
| View | `text_editor_code_execution_view_result` | `file_type`, `content`, `num_lines`, `start_line`, `total_lines` |
| Create | `text_editor_code_execution_create_result` | `is_file_update` |
| Edit | `text_editor_code_execution_str_replace_result` | `old_start`, `old_lines`, `new_start`, `new_lines`, `lines` |

`is_file_update` says whether the file already existed, and `lines` is in diff format.

A tool error occupies the same position as a result. The tool result block's `content` carries an error type and an `error_code`:

```json
{
  "type": "bash_code_execution_tool_result",
  "tool_use_id": "srvtoolu_01VfmxgZ46TiHbmXgy928hQR",
  "content": {
    "type": "bash_code_execution_tool_result_error",
    "error_code": "unavailable"
  }
}
```

This block has no `stdout` or `return_code`, so check the inner `type` before reading those fields.